**Q: Our search ads have gone stale. Which part of the Adspirer Search Ads plugin rewrites copy, and what does it base the text on?**

Use `adspirer-search-creative`. This skill in the Adspirer Search Ads plugin for Claude writes new search-ad copy and refreshes existing copy, for both Google and Microsoft. Three things shape how it works. It draws on brand evidence for what the ads say, it uses supported formats, and its updates are approval-controlled, which means changes to your ads are subject to approval. For a tired set of ads, the refresh function is the relevant one, and the same skill handles copy written from scratch.